# Worked Example: A Zoom User Lookup Returns 404

A developer with a User OAuth app calls the Zoom REST API at `https://api.zoom.us/v2/users/user@example.com` and receives HTTP 404 with this body:

```json
{
  "code": 1001,
  "message": "User does not exist: user@example.com"
}
```

The troubleshooting checklist in the partner-built Zoom plugin (repository anthropics/knowledge-work-plugins) says such a response holds three clues. The HTTP status indicates the category of error, such as auth, validation or server. The message gives the specific details, here naming the address that was not found. The Zoom error code, 1001, maps to a specific issue.

For "404 User not found", the plugin's common-fixes table directs attention to the `me` keyword and says User OAuth apps should use it. The corrected call is:

```javascript
fetch('https://api.zoom.us/v2/users/me', {
  headers: { 'Authorization': `Bearer ${userToken}` }
});
```

The app also needs something to display when a call fails. The plugin's reference recommends user-friendly messages and offers a function for them, shown here with two of its five entries:

```javascript
function getUserFriendlyError(error) {
  const errorMap = {
    1001: 'User not found. Please check the email address.',
    300: 'Invalid request. Please check your input.'
  };
  
  return errorMap[error.code] || 'An unexpected error occurred. Please try again.';
}
```

Given the failed response above, `error.code` is 1001, so the function returns "User not found. Please check the email address." Had the code been 300, the result would have been "Invalid request. Please check your input." A code with no entry in `errorMap` yields "An unexpected error occurred. Please try again."